**Permission prompts from background subagents in Claude Code**

A background subagent is a Claude Code assistant that runs a delegated task concurrently with your main conversation. When it reaches a tool call that needs permission, Claude Code surfaces the prompt in your main session and names the subagent that is asking. Approve the prompt and the subagent continues. Press Esc and only that one tool call is denied; the subagent itself is not stopped.